**Writing a unit test mock: what does the Claude Admin API send back after removing an Enterprise member? The full user record?**

Not the full record. Removing a Claude Enterprise member returns a short confirmation with two fields, a `type` of `user_deleted` and the member's `id`:

```json
{
  "type": "user_deleted",
  "id": "user_01AbCdEfGhIjKlMnOpQrSt"
}
```

The Python SDK method is named `remove`:

```python
import anthropic

client = anthropic.Anthropic()

removed_user = client.organization.users.remove("user_01AbCdEfGhIjKlMnOpQrSt")

print(f"id: {removed_user.id}")
```

It calls `DELETE /v1/organizations/users/{user_id}` and needs the `write:members` scope. Your tests should also cover refusals: members with administrative roles can't be removed this way, and removals return 400 when an identity provider manages membership through SCIM.